Anthropic's article "How to prepare for AI-driven code modernization projects" (September 23, 2026) argues that the bottleneck in modernization moves once agents are involved. Its authors, writing for Anthropic's forward deployed engineers, say that efforts once scoped as multi-year and all-hands can now finish in months or weeks, while the organizational work on either side often remains the same. When agents accelerate the writing of changes, the constraint shifts from producing changes to mobilizing the organization around them. The reason given is that review processes were built assuming a human wrote each change and a human would review each diff.